**What does your-materials do in Recruiter BFF? Resume only?**

It covers more than the resume. According to the Recruiter BFF listing in the Claude marketplace, the your-materials skill improves a user's job-search materials in three areas: resume bullets and summary, the LinkedIn headline and About section, and written application answers. The listing specifies that the improvements are made in the user's own voice. A request such as "review my resume" is one of the phrases the skill is used for.